**Why an AWS role test fails in a direct message with `@Claude`**

An admin who connects an IAM role in Claude Tag and tries it in a personal direct message with `@Claude` will see the test fail. Claude can report HTTP 403 with a reason beginning `request blocked: federated connections work only in agent sessions`. The direct message is a personal session, while the role is usable only in an agent session such as a Slack channel. This limit holds for all Claude Tag federated connections, of which AWS roles are one type.